**Template: a bug report about a Claude Managed Agents session**

Most fields below can be filled in without code from the Console session viewer, found in the Console sidebar under Managed Agents, then Sessions. Only Developers and Admins can open it. The viewer offers a session list, a timeline minimap, a transcript and an Inspector side panel, and it is worth consulting before anyone parses the event stream by hand.

**1. Links.** Paste the session's Console link. Add a second link with `?event={event_id}` appended to the session URL, so that the reader lands on the exact event.

**2. What the agent did.** Summarize from the transcript, which is grouped by model request and shows thinking, tool calls with inputs and results, and streaming text. To find the moment, type an event ID, event type, tool name or piece of text into the Filter events box, and press Enter to step between matches.

**3. Attachment.** Copy the events or download them as JSON. State whether a filter was active, because in that case the export holds only the filtered events.

**4. Raw event.** Paste the JSON from the Inspector's Events tab, which lists raw events in server order. If the bug concerns streamed text and the page was open while the message streamed, add what the Deltas view shows.

**5. For hung reads: the exact URL called.** If `GET /v1/sessions/{id}/events` (the paginated list) returned headers and then hung, check whether the client really called the long-lived `GET /v1/sessions/{id}/events/stream`. If the URL was right, the likely cause is a server-side stall. Report it, and do not treat it as a client-configuration problem.